**Upgrading our MCP tunnel Helm chart from 1.x. Anything to change outside the cluster? Our federation rule uses `org:manage_tunnels`.**

That scope is the thing to change. When you take the Anthropic Helm chart for Claude Platform MCP tunnels (research preview) from 1.x to 2.0.0 or later, open the Claude Console and switch the federation rule's scope from `org:manage_tunnels` to `workspace:manage_tunnels`.

This applies to deployments with programmatic access, where the chart's setup component authenticates through Workload Identity Federation and needs a rule scoped to `workspace:manage_tunnels`. The edit is made in the Console, separately from the `values.yaml` change that moves the tunnel ID from `api.wif.tunnelId` to `tunnel.id`.